If an MCP tunnel on Claude Platform (research preview) accepts no connections and is absent from the Claude Console's agent MCP server picker, check whether it has an active certificate, because a tunnel lacking one shows both symptoms. Anthropic checks the inner TLS connection to the tunnel's proxy against certificates registered on that tunnel. What the tunnel needs, then, is a registered, active CA certificate.